A `compaction` block can lead to an async tools error in the Claude Messages API if the application drops the messages before it. Those messages may contain an async call, and a late result for that call (one sent after its first result) then has no matching `tool_use` block. The request fails with the 400 ``unexpected `tool_use_id` found in `tool_result` blocks``. Trimming the history can do the same. Restore the missing messages from your own copy, with both the call and its results. If no copy exists, drop every result of that call.